# Decision Guide: Choosing a Zoom Video SDK Rendering Path on Windows

A Windows application built on the Zoom Video SDK can show video in two ways. With the Canvas API, the SDK renders directly to the application's window handle. With the Raw Data Pipe, the application receives YUV420 frames and renders them itself. The advice below comes from the Windows Video SDK guide in the partner-built Zoom plugin of Anthropic's knowledge-work-plugins repository.

**Does the application only need to display video?** Choose the Canvas API. The guide recommends it for standard video display, and its comparison table lists standard apps as the intended use. The table credits the Canvas API with 3 lines of code, hardware-accelerated performance and professional quality.

**Does it need the frames themselves?** Choose the Raw Data Pipe, which the guide reserves for cases where frame-level access is needed for AI, effects or custom recording. The guide lists five advantages of this path:

- It gives full access to raw YUV frames.
- It lets the application apply custom video effects.
- It allows video to be processed for AI/ML.
- It can record to custom formats.
- It can composite multiple streams.

**What does that choice cost?** The comparison table recommends the Raw Data Pipe for advanced processing and sets its complexity at 50+ lines of code. Its performance is CPU-bound, and its picture quality depends on the implementation.

The guide's own summary states the rule in two sentences: "Use Canvas API for standard video display. Use Raw Data Pipe only when you need frame-level access for AI, effects, or custom recording."